**I want delegation rules for my coding agent: parallel helpers for wide jobs, none for tiny edits. Any sample wording for Claude Opus 4.8?**

Here is a toy example for a coding use case that sets a rule in each direction:

```text
Do not spawn a subagent for work you can complete directly in a single response (e.g. refactoring a function you can already see).

Spawn multiple subagents in the same turn when fanning out across items or reading multiple files.
```

The first sentence keeps small, visible work in the main agent. The second asks for several subagents at once when the job is broad. Claude Opus 4.8 tends toward fewer subagents by default and is steerable through prompting, so adapt both conditions to your own tasks.